**I'm new to Claude Code and noticed it has telemetry. Does that mean my source code or the commands it runs end up in those events?**

No. The telemetry events that Claude Code sends don't include user data such as your code, your file paths, or Bash commands. If you would still rather send no telemetry, set the environment variable `DISABLE_TELEMETRY` to any non-empty value before launching. On macOS, Linux or WSL:

```bash
export DISABLE_TELEMETRY=1
claude
```

Opting out this way also disables feature-flag fetching. A value of `0` or `false` counts as opting out too, so unset the variable when you want telemetry on again.